What can a platform team actually set on the tunnel stack that runs MCP tunnels in Claude Enterprise? The configurable items fall into proxy settings and chart values. A team deploying the stack on Kubernetes with Helm, or tuning it after the first tool call has been tested, finds both kinds described together. Anthropic's name for the reference that holds these proxy settings and chart values is "Configuration."